**Q: Our plan says `PN-4471-B` and the MES says `4471B`. What does the Claude for Manufacturing morning report do with that?**

The plugin's daily-production-report skill tells Claude neither to match them silently nor to refuse. Dropping the row makes output against plan look broken, and joining it without a word applies a fix nobody approved. A normalization (a rule mapping one spelling to another) that is already approved, in the consolidated dataset or on the plant profile's `### Approved normalizations` list, is used as it stands. Any other match shows its variance labelled provisional, with each normalization beside it and both spellings verbatim: `4471B` → `PN-4471-B`, format drift. Claude then asks for a yes on each. Until it gets one, the rows stay provisional in the table and in any total built on them.